**`baa_confirmation_required`**

`baa_confirmation_required` is an HTTP 400 error in the Claude platform's Workspaces API. It means the organization has a Business Associate Agreement (BAA), which does not cover Enterprise Frontier Safeguards, and so the request changed nothing. The fix is to make the change in the Claude Console and confirm there that no protected health information (PHI) will be sent to the Workspace. The error's details object, `BAAConfirmationRequiredErrorDetails`, carries the code:

```
error_code: "baa_confirmation_required"
```